**Q: LinkedIn Ads Optimizer shows "Verified" on the Claude marketplace. That means Anthropic built it, right?**

It doesn't. LinkedIn Ads Optimizer – Automations.app is made by Automations.app. "Verified" is the plugin's developer tier, and the Claude marketplace explains the tier this way: "Verified plugins come from developers whose identity Anthropic has verified." The label therefore refers to Anthropic having verified who the developer is, and the maker named on the listing is Automations.app. The marketplace files the plugin, which audits LinkedIn Ads in Campaign Manager, under three categories: Marketing, APIs and Finances.